**Why does my retry show cache reads on a model that never saw this conversation?**

*Each Claude model has its own prompt cache, so I assumed that retrying a refusal on a different model must always show up as a cache write. My retry with a fallback credit token reports zero cache creation. Is that a bug?*

That's the credit at work. Fallback credit (beta on the Messages API, header `fallback-credit-2026-07-01`) bills the part that the first model read from its cache at the read price on the retry. Once the status is `redeemed`, those tokens are counted under `cache_read_input_tokens` and no longer under `cache_creation_input_tokens`. With 100,000 credited tokens, the relevant `usage` fields look like this:

```json
{
  "cache_creation_input_tokens": 0,
  "cache_read_input_tokens": 100000,
  "fallback_credit": { "status": { "type": "redeemed" } }
}
```